**Do the stored connection records need rewriting?**

A pet-boarding platform keeps a database row for each kennel's remote tool server: address, label and access token. Planning a request-format upgrade, the developer wonders whether those rows need a schema change.

They don't. The platform uses the MCP connector (beta, Messages API) to reach remote Model Context Protocol servers, and migrating from the deprecated `mcp-client-2025-04-04` to `mcp-client-2025-11-20` leaves `type`, `url`, `name` and `authorization_token` in `mcp_servers` as they were. Only `tool_configuration` leaves the entry. Tool settings go into a new `mcp_toolset` object, which repeats the server's `name` as `mcp_server_name`:

```json
"mcp_servers": [
  {
    "type": "url",
    "url": "https://mcp.example.com/sse",
    "name": "example-mcp",
    "authorization_token": "YOUR_TOKEN"
  }
],
"tools": [
  {"type": "mcp_toolset", "mcp_server_name": "example-mcp"}
]
```

The stored label is therefore read twice when a request is built, and the matching value ties the toolset to its server.